**Q: My page layout changes while a Zoom meeting is running in Component View. I assume I have to call `client.init()` again with new dimensions to make the meeting UI bigger. Is that how it works?**

No, a second initialization is not the approach that the Zoom plugin's Component View skill describes. According to that skill, the size of the container element determines the size of the embedded meeting UI in the Zoom Meeting SDK for Web. Dynamic resizing is therefore a matter of changing the container's `style.width` and `style.height`. With a container whose id is `meetingSDKElement`, the skill's example looks like this:

```javascript
// Just resize the container
document.getElementById('meetingSDKElement').style.width = '1200px';
document.getElementById('meetingSDKElement').style.height = '800px';
```